Amara develops a WPF desktop application for a materials testing lab. Technicians want the results report displayed inside the main window, and a supervisor just wants a fast look at a page before printing.

For DevExpress projects like hers, the Dx Reporting plugin in the Claude marketplace includes devexpress-reports-wpf, a skill for DevExpress WPF Reporting on .NET and .NET Framework. Its description says to use it when embedding `DocumentPreviewControl` in a WPF window and when using `PrintHelper` for quick previews, among other tasks. The technicians' request matches `DocumentPreviewControl`, because the preview sits in the application's own window, and the supervisor's matches `PrintHelper`. The skill names both .NET and .NET Framework, so it applies whichever her application targets. She adds it by following the listing's "Add to Claude" link.